**I fixed a typo in a comment I'd already posted on a Claude Slides deck, hit Return, and it didn't save. Why?**

Editing uses a different key from posting. For a comment that's already on a Claude Slides deck or a Claude Design design, you save changes with Cmd+Return on Mac or Ctrl+Enter on Windows. Return (Enter on Windows) by itself doesn't save an edit. The mix-up is easy to make, because plain Return does post a new comment or a reply. If you want one habit for everything, Cmd+Return (Ctrl+Enter) works for posting comments, sending replies, and saving edits.